**Q: Some generated `*ServiceTest` methods in anthropic-sdk-csharp have no `[Fact]` attribute. That's on purpose because they run through a wrapper, isn't it?**

Yes. In the anthropic-sdk-csharp repository, generated `*ServiceTest` methods fall into three groups:

- Methods with a `[Theory] + [AnthropicTestClients]` wrapper in a `*MultiClientTest` class run against every client flavour, and their own `[Fact]` is removed.
- The remaining methods keep `[Fact]` and run once, against the default client.
- Methods marked `[Fact(Skip = …)]` are left exactly as they are, because the mock can't serve those endpoints.

A generated method with no `[Fact]` should therefore have a matching wrapper in a `*MultiClientTest`, which is where it actually runs.